**`BetaToolRunner.generateToolResponse(signal?)` (Anthropic TypeScript SDK)**

`generateToolResponse()` gets the tool response for the last assistant message, if any tools need to be executed, so check the result before reading its `content`. The optional argument is an `AbortSignal` that is passed to the tools' `run` methods. Without it, the beta tool runner uses the signal from its request options.

```ts
for await (const message of runner) {
  const toolResponse = await runner.generateToolResponse();
  if (toolResponse) {
    console.log('Tool results:', toolResponse.content);
  }
}
```